The two repository lists on a Claude Tag Bundle, `repositories` and `read_only_repositories`, record the GitHub repositories that Claude may write to and the ones that it may only read wherever the Bundle is attached in Slack. They are available through the Claude Tag API, a beta for Claude Enterprise organizations only. These lists are not a full audit of the Bundle's GitHub access. A Bundle can hold access that appears in neither field, so reading both of them gives an admin only part of the picture.